# Worked example: a Claude Code skill that runs its own script without a permission prompt

The goal is a skill named `render-chart` that turns a CSV file into a chart by running `scripts/render.sh`, a script stored in the skill's directory. Claude should be able to run that script without stopping for a permission prompt.

The `SKILL.md` file:

```yaml
---
name: render-chart
description: Render a chart from a CSV file
allowed-tools: Bash("${CLAUDE_SKILL_DIR}/scripts/render.sh" *)
---

Run `"${CLAUDE_SKILL_DIR}/scripts/render.sh" <csv-file>` to render the chart.
```

**Step 1: resolve the variable.** `${CLAUDE_SKILL_DIR}` stands for the directory holding the skill's `SKILL.md`, so it locates bundled files regardless of the current working directory. Installed at `~/.claude/skills/render-chart/`, the skill sees the variable expand to that directory. If the skill were part of a plugin, the value would be the skill's own subdirectory within the plugin rather than the plugin root.

**Step 2: note where it is replaced.** Claude Code substitutes `${CLAUDE_SKILL_DIR}` and `${CLAUDE_PROJECT_DIR}` both in the markdown body and in Bash rules under `allowed-tools`. Plugin skills get `${CLAUDE_PLUGIN_ROOT}` and `${CLAUDE_PLUGIN_DATA}` substituted in those two places as well. In this file the variable occurs once in each place, and both occurrences expand to the same directory.

**Step 3: compare the results.** The body tells Claude to run the quoted path to `render.sh`, and the `allowed-tools` rule names that same quoted path. The rule matches the exact command the body asks for, so the bundled script runs without a permission prompt.